**Who runs the function in Claude's tool use flow**

When a developer describes functions in the `tools` parameter of a Claude API request, for instance on Google Cloud's Vertex AI, running those functions remains the job of the developer's own code. Claude's contribution is limited to choosing the tool and supplying its parameters. The program has to read the function name and inputs out of Claude's response and then execute the call itself. The place where it finds that information is the ToolUse block of the assistant message.